A quality reviewer going through a trial forecast finds a sentence that is simply the forecast's own opinion, with no paper or registry record that could confirm or refute it. He asks how such a statement is handled when the checkers rely on public material.

In the Clinical Trial Forecast skill from Anthropic's anthropics/life-sciences repository, the claim-extraction prompt provides a flag named `sponsor_only`. Claude is told to set it to true in two cases. One is when the claim's substance rests only on the person's request in `question.md` or the background they supplied in `intake/`. The other is when the claim is purely the forecast's own judgement, with nothing public to check. The reviewer's sentence fits the second case, so its entry should have `sponsor_only` set to true.